**Q: I'm new to this. If I follow the Docker Compose quickstart for Claude's MCP tunnels, what actually ends up running, and what URL does Claude hit?**

You end up with three containers. Two of them form the tunnel stack: the proxy, whose Compose service is named `mcp-proxy`, and `cloudflared`. The third is a sample MCP server that runs next to the stack so you have something to call.

Once all of them are up, Claude reaches the sample server at this address, where the placeholder is the domain the Claude Console assigned to your tunnel:

```
https://echo.<your-tunnel-domain>/mcp
```

No public port is listening on your machine while this works. Keep in mind that MCP tunnels on Claude Platform are a research preview feature and need an access request first.